**Q: I work in quality, and we already have years of documentation sitting in our own systems. Do Bluenote's agents do anything with existing material, or do they only write new documents?**

They work with existing material in two ways, according to Anthropic's case study on Bluenote, which builds Claude-powered agents for life sciences organizations. First, the agents check existing documentation against the latest regulatory guidelines, identify gaps in it, and propose opportunities for increased compliance and quality. Second, they securely retrieve data from clients' data warehouses and quality management systems. That retrieval is meant to provide end-to-end data traceability and consistency.